Months ago, a wedding photographer heard that Anthropic was testing an assistant that handles chores on its own. She assumed it was still an early trial with a queue to join, and she wants to know whether she has to sign up and wait her turn.

She does not. The assistant she heard about is Claude Duet, Anthropic's proactive agent, and on December 10, 2026, Anthropic announced that it was out of research preview, with no waitlist. What decides her access now is her plan and her location. Claude Duet is available to Pro, Max, Ultra, and Team subscribers on iOS, Android, Mac, and the web, except in the EEA, the UK, and Switzerland. On Team plans, Anthropic set December 17, 2026 as the date it turns on.